**Doesn't the Anthropic TypeScript client always need `apiKey` passed in? A Claude Managed Agents sample I found calls `new Anthropic()` with empty parentheses, and I assumed it was a typo.**

It isn't a typo. With no arguments, the client resolves credentials from the environment: `ANTHROPIC_API_KEY`, or `ANTHROPIC_AUTH_TOKEN`, or a profile from `ant auth login`. For local development this form is preferred, and you shouldn't hardcode a key.

```typescript
import Anthropic from "@anthropic-ai/sdk";

const client = new Anthropic();
```

The `apiKey` option does exist, but it is only for cases where you must inject one specific key:

```typescript
const client = new Anthropic({ apiKey: "your-api-key" });
```